**Q: Verdict options in the single-agent-loop-kit audit? Which one is the default?**

There are five: `main`, `fold`, `merge:<other>`, `as-tool` and `keep`. Every agent in the inventory receives one of them during the audit step of Anthropic's single-agent-loop-kit skill.

The default is `fold`. It applies when the subagent amounts to a prompt, meaning procedure or domain knowledge, plus some API calls, and nothing about its work needs a separate context. A folded subagent stops being its own model loop and becomes a skill, tools, or both inside the main agent.